**Should the document and my question be two separate messages when I ask Claude for citations, or one?**

One user message carries both in the standard pattern for plain text and PDF documents. Its `content` list holds the `document` block first, then a `text` block with the question. Here it is with the Claude API Python SDK and `claude-opus-5-6`:

```python
import anthropic

client = anthropic.Anthropic()

response = client.messages.create(
    model="claude-opus-5-6",
    max_tokens=1024,
    messages=[
        {
            "role": "user",
            "content": [
                {
                    "type": "document",
                    "source": {
                        "type": "text",
                        "media_type": "text/plain",
                        "data": "Plain text content...",
                    },
                    "citations": {"enabled": True},
                },
                {"type": "text", "text": "Summarize this document."},
            ],
        }
    ],
)
print(response)
```

For a PDF, the layout stays the same and only the document's `source` changes, to a `base64`, `url` or `file` source.